**`region` on the Vertex client of the Anthropic PHP SDK**

`region` became an accepted setting on the Vertex client of the Anthropic PHP SDK in version 0.52.0, released on 2026-09-28. The same release deprecated `location`. The change was specific to the Vertex client, and PHP code written for it against 0.52.0 or later should use `region` in place of the deprecated name.